Over a single afternoon, an executive assistant has to look up recent headlines about a competitor, compare office chairs for sale, and find a research paper that her manager half remembers. She wonders whether one search tool can be aimed at such different kinds of material.

In the Nimble plugin for Claude, web searches are run by the Web Expert skill, the part that handles real-time lookups and live research. It searches across eight focus modes: general, coding, news, academic, shopping, social, geo and location. Her three tasks line up with three of them: news for the headlines, shopping for the chairs and academic for the paper. The other five, general, coding, social, geo and location, complete the set.